**Finding a private company in the Archil EDGAR demo's data**

Asking about a private company hits a limit in SEC insider filings, which include only SEC registrants. Such a company may still appear, with its officers and directors, in records of private offerings going back to 2008, and the analyst agent states what the data cannot show. Those records are the Form D data sets. The Archil EDGAR demo in anthropics/claude-quickstarts loads them through `seed.py`, together with a series of roughly 640 MB per quarter containing each number from all 10-K and 10-Q filings since 2009, the SEC's Financial Statement Data Sets.